**A single `anthropic-beta` header on AWS, Google Cloud and Foundry**

One comma-separated `anthropic-beta` header is the way to send several betas (experimental Claude features) on Claude Platform on AWS, Claude Models on Google Cloud (Anthropic managed), Claude Models on Google Cloud (Google managed) and Claude in Microsoft Foundry:

```http
anthropic-beta: feature1,feature2
```

Splitting the names across headers has a cost on Claude Models on Google Cloud (Google managed). That platform reads one `anthropic-beta` header and ignores the others, so betas named in the ignored headers have no effect.